Claude Cowork lets users schedule recurring tasks, meaning tasks that repeat. Cowork is the Anthropic product for collaborating with Claude on shared workspaces and long-running tasks, and scheduling is one of the ways it handles tasks. It is a different capability from projects, which Cowork provides for organizing tasks.